**`{"type": "self"}` in the lead/worker pattern**

`{"type": "self"}` is the roster entry that lets a Claude Managed Agents (beta) coordinator spawn a copy of itself. In the lead/worker pattern, where a cheaper worker agent does the bulk reading, the lead is told to use such a copy only for a sub-analysis that needs its full capability. Verification and the final synthesis stay with the lead. The lead's `system` prompt, set through the Python SDK's `client.beta.agents.create`, includes:

```python
"Keep verification and the final synthesis for yourself; spawn a copy of yourself only for a sub-analysis that needs your full capability."
```